**Q: Canopy's search filters can be chained together and sorted, not just used one condition at a time, right?**

Right. In the build plan for Canopy, the JIRA-like app specified in Anthropic's archived `anthropics/riv2025-long-horizon-coding-agent-demo` repository, the JQL-like filter syntax includes the `AND`, `OR` and `NOT` operators. Parentheses group conditions, and `ORDER BY field ASC/DESC` sorts the results in ascending or descending order. A query that puts those pieces together could look like this:

```
(type = Bug OR priority = High) AND sprint = ACTIVE ORDER BY storyPoints DESC
```

It would select bugs or high-priority issues in the current sprint, sorted by story points from highest to lowest.